If guaranteed capacity is a requirement for your Claude API workload, the step to take is contacting Anthropic sales through https://claude.com/contact-sales. Buying into the prioritized service tier is not an option for a new customer: the arrangement that unlocked it, the Priority Tier capacity commitment, can no longer be purchased. Only organizations whose commitment already exists still use that tier, and they do so until their contract ends.